**Migrating Claude Desktop off Salesforce's `headless-360` beta server. Is swapping the URL in our MCP entry enough?**

The URL is only part of it. The managed MCP server entry also needs the new Consumer Key from the redone Salesforce org preparation as its client ID, and the name must be exactly `salesforce`, since Claude Desktop matches the entry to the plugin's server by name. For MDM or a bootstrap server, the `managedMcpServers` entry is:

```json
{
  "name": "salesforce",
  "transport": "http",
  "url": "https://api.salesforce.com/platform/mcp/v1/platform/headless",
  "oauth": {
    "clientId": "YOUR_CONSUMER_KEY",
    "authorizationServer": ["https://login.salesforce.com"],
    "callbackHost": "localhost"
  }
}
```

A sandbox org uses `https://api.salesforce.com/platform/mcp/v1/sandbox/platform/headless` and the sandbox's login URL, such as `["https://test.salesforce.com"]`, as the authorization server. The marketplace entry also has to change, and users must install and connect the new plugin.